**Q: If we set `isDesktopExtensionDirectoryEnabled` to `false`, nobody can install Claude Desktop extensions anymore, correct? Except our own uploads?**

Both assumptions are off. With that device key set to `false` on a computer, members can't install anything from the extension directory, and that includes the extensions your organization uploaded. Extensions they previously installed from the directory also stop getting updates. The key doesn't close every route, though: while your organization's desktop extension allowlist is off, members can still install an `.mcpb` file they have. Turning on the allowlist (Team and Enterprise plans) prevents installs from `.mcpb` files, and setting `isDesktopExtensionEnabled` to `false` turns extensions off on the computer altogether.